# How to prepare a personal Claude Code skill for your claude.ai account

A personal skill is a directory under `~/.claude/skills/` that holds a `SKILL.md` file. To use one in Cowork, in cloud sessions or in scheduled tasks, you enable it for your claude.ai account, which means uploading it to claude.ai. Review the file against the upload rules first.

1. **List the frontmatter fields.** Claude Code lets skills at every level, plugin skills among them, use its full set of fields. Once a skill goes outside Claude Code, only fields from the Agent Skills spec are allowed.

2. **Keep only spec fields.** An account upload follows the same rule as any claude.ai upload, so the frontmatter may hold `name`, `description`, `license`, `compatibility`, `metadata` and `allowed-tools`. Remove extensions such as `argument-hint`, `model` or `context`.

   ```yaml
   ---
   name: deploy
   description: Run the deployment checklist
   ---
   ```

3. **Read the body for Claude Code-only features.** Dynamic context injection and other features particular to Claude Code don't function in claude.ai chat or through the API. Rewrite instructions that rely on them if the skill will be used there.

4. **Upload and read any error.** A leftover field is not dropped for you. The upload fails outright and names the offending key:

   ```
   Unexpected key(s) in SKILL.md frontmatter: argument-hint. Allowed properties are: allowed-tools, compatibility, description, license, metadata, name
   ```

5. **Know the command for the synced skill.** When a skill is synced from claude.ai to Claude Code, its command comes from its name on the account. An account skill `deploy` is typed as `/deploy` while no other command uses that name.